Editors at a newsroom notice that their fact-checking assistant sometimes stalls for six minutes on a simple question. The traces explain it: Claude asked for a quick archive lookup and a slow video authenticity check in the same turn. The lookup finished in a second, then sat unused.

This is how ordinary tool results work on the Claude Messages API. Claude receives none of a turn's tool results until the slowest call returns, so the video check delays everything else.

Async tools remove the delay. The application declares the wait tool (`{ "type": "wait_20261101", "name": "wait" }`) in `tools`, answers the lookup normally, and answers the video check right away with a `tool_result` whose `status` is `"running"`. Claude can keep working with the archive data. The verdict arrives later as another `tool_result` for the same call.